**`ZoomVideo`, `VideoClient`, `Stream` and `Participant`: the object levels**

`ZoomVideo` is the global module and default export of the Zoom Video SDK for Web, and it sits at Level 0 of the SDK's object tree. According to the Zoom plugin's "Singleton Hierarchy: Navigation Guide" in anthropics/knowledge-work-plugins, `VideoClient` is the root singleton at Level 1. Level 2 holds the media `Stream`, labelled the main interface, together with the feature clients such as `ChatClient`. The `Participant` object is Level 3.

```js
const client = ZoomVideo.createClient();   // Level 0 → Level 1
const stream = client.getMediaStream();    // Level 2
const user = client.getCurrentUserInfo();  // Level 3
```